An AI-powered avatar that acts as a tour guide is one delivery option for interactive product demos that are shared externally, and presenting the demo live during a call is the other. Both options come from the Claude marketplace listing for Reprise, which words them this way: "Use your demos live on a call or share externally with an AI-powered avatar tour guide."